A `memory_store` resource attaches a memory store to each session created from a Claude Managed Agents deployment (beta API). The store is named by `memory_store_id`, an ID of the form `memstore_...`, and it must belong to the caller's organization and workspace. The optional `access` field defaults to `read_write`. Setting it to `read_only` mounts the store as a read-only filesystem.

```json
"resources": [
  {
    "type": "memory_store",
    "memory_store_id": "memstore_abc123",
    "access": "read_only"
  }
]
```